"The need isn't for AI to make medical decisions; instead, the need is to bring buried issues to the foreground so that clinicians can make medical decisions." Early cirrhosis in a gastrointestinal patient and a never-flagged aneurysm in a vascular patient were the examples offered for such buried issues, which appear across specialties. The speaker was Dr. Peter McCaffrey, Chief Digital and AI Officer at the University of Texas Medical Branch (UTMB), explaining why he sees Qualified Health's Claude-powered platform as more than a tool for cardiology, where it began.